The depot computer that writes restocking plans for a vending-machine operator has been gaining time for months. Its identity tokens, stamped by that fast clock, now look as though they were issued two minutes from now, and Claude API logins fail.

The planner uses Workload Identity Federation on Claude Platform, which exchanges a signed JWT for a short-lived Anthropic token. Anthropic requires `exp` (expiry) to be in the future and both `nbf` (not before) and `iat` (issued at) to be in the past, within a skew window of 30 seconds. Two minutes is outside that window. When the workload host's clock has drifted, Anthropic rejects an otherwise valid token.

The response is a `401` reading only `Authentication failed`, so check the Claude Console's authentication history for the failed step. Decode the JWT, compare the three timestamps with the true time, and correct the host's clock.